**Async tools plus message threads: what retention applies?**

The thread's retention applies. On their own, async tools on the Claude Messages API are eligible for zero data retention (ZDR), with restrictions for Covered Models, and they add no storage when no message thread is involved. Message threads are not ZDR eligible. Once async tools run on a thread, that thread's own retention covers the entire conversation.

Running calls are included. A running call is one that your app answered with a `tool_result` whose `status` is `"running"` and that has no final result in `messages` yet. The ZDR eligibility of async tools doesn't exempt those calls from the thread's retention.